**Q: I've been parsing `claude_code_version` to decide which protocol features my TypeScript Agent SDK app can use. Is that still the recommended way?**

There's a better tool for it. The init message, `SDKSystemMessage`, has a `capabilities` array naming the protocol behaviors the Claude Code CLI implements, so you can feature-detect rather than compare version strings.

```typescript
if (message.type === "system" && message.subtype === "init") {
  const hasReceipts =
    message.capabilities?.includes("interrupt_receipt_v1") ?? false;
}
```

Treat the array as an open set. Ignore any value you don't recognize, and test for the particular capability whose behavior you depend on. The field requires Claude Code v2.1.205 or later and is absent on earlier CLIs, which is why the example uses optional chaining.